Before launch, the developer of a flashcard app for language learners fills in a spreadsheet of expected token use. She plans to attach sample inputs to two tools: three simple ones for a card-creation tool, and two for a deck-import tool whose cards sit inside a deck object. The spreadsheet has no row for them yet.

On the Claude API those samples go in each tool's `input_examples` field, and they are placed in the prompt next to the schema, so each one adds input tokens. An example with a few flat values adds about 100 tokens, and an example with nested objects adds about 200.

Her three flat samples come to roughly 300 tokens and the two nested ones to roughly 400, or about 700 extra input tokens in a request that carries both tools. These figures are approximate.